**The wildcard warning in an interactive Claude Code session**

In an interactive session, Claude Code v2.1.305 and later shows the "has a wildcard before the rest of the command" warning in short form, as a row below the startup banner:

```text
⚠ Allow rule Bash(git -C * status *) allows any option at its * · use an exact value
```

The full text of the warning is written to the debug log. Run `/permissions` in the session and select the rule to see where it is defined.